"Should I take the boat out tomorrow?" prompts a sailing app's Claude API agent to request wind, tides and harbor notices in one response. The user still waits for the sum of all three lookups, because the code executes them in a loop.

Several independent tool calls in one response is called parallel tool use, and the latency disappears only when the application does its part. It must run those calls concurrently, then return every tool result in a single user message, with the results placed before any text. The developer should also check that nothing in the code disables parallel calls.

The app has another pair of tools, one that reserves a mooring and one that charges for it. Tools like these, with side effects or ordering requirements, may need to stay sequential.